# Claude Security: Questions and Answers

**What does Anthropic's Claude Security actually do? I keep seeing the name but I'm new to AppSec tooling.**

Claude Security is an Anthropic product that works on your codebase in three stages. It first scans the code, approaching it the way a security researcher would. Each finding is then validated before it reaches your security team, so what lands in front of your engineers has already been checked. Finally, Claude Security generates a targeted patch for the issue, and you can open that patch and work through it in Claude Code. Put together, the product covers scanning, validation and patch generation, with Claude Code as the place where a person picks up the proposed fix and takes it forward.

**I've run security programs for years. Is the pitch for Claude Security basically "it finds more bugs"?**

Not quite. Anthropic frames it around speed to remediation. On the page for its webinar "Claude Security: Putting Claude to Work for Defenders", Anthropic states: "The metric that matters for security teams today is time from scan to shipped fix." It goes on to say that Claude Security is built around closing that gap. In that framing, the interval to measure begins when a scan runs and ends when the fix has shipped. The product's design follows from this: Claude Security validates findings before they reach the team and produces a targeted patch to work through in Claude Code.

**Availability? I heard beta, Enterprise plan.**

That matches how Anthropic described it. The page for the webinar "Claude Security: Putting Claude to Work for Defenders" said that Claude Security was "in public beta for Claude Enterprise customers". Two conditions sit in that phrase. The release stage was a public beta, and the audience named was Claude Enterprise customers. The statement reflects the product's status as of that webinar page, which invited viewers to a demo of Claude Security taking a team from first scan to merged fix.

**Did Anthropic try Claude Security out with real teams, or did it go straight to beta? I'm curious what they got out of it if so.**

Anthropic ran a preview of Claude Security, and hundreds of teams took part. The company says it drew lessons from those teams in three areas. The first was detection quality. The second was how to get from a finding to a fix faster. The third was turning scans into ongoing coverage. These lessons are one of the listed topics in Anthropic's webinar "Claude Security: Putting Claude to Work for Defenders", under the heading "What we learned in preview", and the webinar description says Anthropic shares what it learned with those hundreds of teams.

**Anthropic talks a lot about safety research. Am I right that they tie Claude Security to that work?**

Yes. Anthropic says that Claude Security connects to its safety research. It pairs this with a second statement: that it put Claude Security's capabilities in defenders' hands first, which it also phrases as having "built for defenders first". Both points appear together in the webinar "Claude Security: Putting Claude to Work for Defenders", under a topic titled "Why Anthropic built this". That part of the webinar is billed as covering how the product relates to Anthropic's safety research and why the company chose to give these capabilities to defenders first.

**We've got a review process and a triage setup that took ages to get right. I assume adopting Claude Security means tearing some of that out?**

According to Anthropic, it doesn't. The company says teams are slotting Claude Security into workflows they already have, and doing so "without ripping anything out". It names three kinds of existing workflow: AppSec (application security) review, triage, and detection. Your review process and triage setup fall within the categories Anthropic lists. This is Anthropic's own account of how teams use the product, and its webinar "Claude Security: Putting Claude to Work for Defenders" covers the subject under a topic called "Where it fits in your stack".

**Is there somewhere I can watch Claude Security being used end to end?**

Anthropic offers an on-demand webinar titled "Claude Security: Putting Claude to Work for Defenders". It features a demo, listed as "Scan to fix, live", that walks through the full path: a first scan, then a validated finding, then a targeted patch worked through in Claude Code. After the presentation comes an open Q&A with the team that built Claude Security. Anthropic invited attendees to bring three kinds of questions to that Q&A, namely deployment, integration and roadmap questions.